Organization admins are not the only people who can rename or archive a Smart Report, update its sharing, give feedback on it, or permanently delete it after archiving. These actions are also open to the member who ran the report under the organization's permission to run reports on a limited scope. The Compliance API calls such a member a delegate, and the term appears in activities such as `claude_insights_report_archived`, `claude_insights_report_renamed` and `claude_insights_report_deleted`.